**Q: I've done integrations before. When Claude offers `build-connector` for an unlisted tool, does it write custom code against the vendor's API?**

No. According to the report-pack skill in Anthropic's Small Business plugin, `build-connector` never hand-builds against a raw API. It follows two steps in order. First it checks the connector directory. If the tool isn't covered there, it connects through Zapier. Report-pack, the skill that delivers an owner's recurring report pack on a schedule, tells Claude to offer `build-connector` when the owner wants the flow to use a tool that isn't connected or listed among its tested connectors.